# Typing the token response in TypeScript

Optional properties are a compact way to record what signing in with Claude (a Beta Service, subject to change) guarantees and what depends on the request. The interfaces below are an app's own types for the token response and for four claims of the ID token, the signed JWT that describes the person.

```typescript
interface TokenResponse {
  access_token: string;
  token_type: "Bearer";
  expires_in: number; // 3600
  scope: string; // granted scopes
  id_token?: string;
  refresh_token?: string;
  refresh_token_expires_in?: number;
}

interface RequestDependentClaims {
  nonce?: string;
  email?: string;
  email_verified?: true;
  name?: string;
}
```

**`id_token` is optional** because it is returned only when `scope` includes `openid`. No other response field identifies the person. The `access_token` expires after 1 hour and plays no part in sign-in, whereas the ID token expires 10 minutes after it is issued.

**The two refresh fields travel together.** A `refresh_token` is returned only for a sign-in that included `offline_access`, and `refresh_token_expires_in`, counted in seconds, is absent whenever that token is.

**Three claims mirror the authorization request.** `nonce` echoes the value that the app sent and is absent if it sent none. `email` needs the `email` scope. `name`, the full name on the Claude account, needs the `profile` scope and an account that has a name.

**`email_verified` is typed `true`, not `boolean`,** since the claim is never `false`. It needs the `email` scope, and at sign-in its absence means unverified. It is `true` after a Google sign-in whose address Google reports as verified, after organization SSO with an address on one of the organization's verified domains, or after the person used a link or code that Anthropic emailed to the address.